A formula written as `=B5*1.05` has its rate typed directly into the calculation, while `=B5*(1+$B$6)` reads the rate from a cell of its own. The second form is the one Claude is told to use in financial models, with every growth rate, margin, multiple and similar assumption placed in a separate assumption cell and referenced from there. The rule appears under "Assumptions Placement" in the `xlsx` skill of Anthropic's claude-agent-sdk-demos Excel demo.